The release plan for a construction-estimating tool has a line reading "if quotes get worse, put the old reasoning token allowance back." The tool is moving to Claude Opus 5.6, and on that model the line can't be carried out.

The allowance is extended thinking: `thinking.type` set to `"enabled"` with a `budget_tokens` value. Claude 4.7 and later models, Claude Opus 5.6 among them, reject `"enabled"` with a 400 error, so there is no rollback from adaptive thinking once the tool runs there.

Tuning happens inside adaptive thinking, where `output_config.effort` sets the depth. These are the Python SDK arguments:

```python
thinking={"type": "adaptive"},
output_config={"effort": "high"},
```

Before moving traffic, the team should run a sample of real requests and compare effort levels on its own evaluations. If responses end with a `stop_reason` of `max_tokens`, raise `max_tokens` or lower the effort.